`onUserLeave` is the user-departure event of the Zoom Meeting SDK Web Client View, and it has nine reason codes numbered 0 through 8. They cover a host ending the meeting, a user leaving from several places, a meeting transfer and removal from the meeting or the waiting room. The Zoom plugin's `zoom-meeting-sdk-web-client-view` skill lists them as follows:

```javascript
ZoomMtg.inMeetingServiceListener('onUserLeave', (data) => {
  console.log('User left:', data);
  // Reason codes:
  // 0: OTHER
  // 1: HOST_ENDED_MEETING
  // 2: SELF_LEAVE_FROM_IN_MEETING
  // 3: SELF_LEAVE_FROM_WAITING_ROOM
  // 4: SELF_LEAVE_FROM_WAITING_FOR_HOST_START
  // 5: MEETING_TRANSFER
  // 6: KICK_OUT_FROM_MEETING
  // 7: KICK_OUT_FROM_WAITING_ROOM
  // 8: LEAVE_FROM_DISCLAIMER
});
```